**Q: Every new hire has to add the same three SSH servers in Claude Desktop's Code tab. Can we hand those out centrally?**

On a third-party deployment, you can use `sshConfigs`. Claude Desktop v4.23118.0 (2026-11-05) added it as a beta setting that offers SSH connections to everyone in Code's environment menu. Listing a connection in `sshConfigs` does not exempt it from your host restrictions: every connection is still checked against `sshHostAllowlist`, the allowlist of SSH hosts. Make sure your three servers pass that allowlist as well as appearing in `sshConfigs`.